# Custom tools and toolsets compared in the Claude beta Messages API

The `tools` array of Anthropic's beta Messages API accepts entries that declare one tool and entries that declare a whole family of tools. A custom tool (`BetaTool`) belongs to the first kind. The browser toolset (`BetaBrowserToolset20260801`) and the computer toolset (`BetaComputerToolset20260801`) belong to the second.

| Question | Custom tool | Browser or computer toolset |
|---|---|---|
| What does one entry declare? | It declares one tool. | It declares a tool family. |
| Does it carry a `name`? | It requires one, of 1 to 128 characters matching `^[a-zA-Z0-9_-]{1,128}$`. | It carries no `name`. |
| Where does the schema come from? | The developer writes `input_schema`, a JSON schema of `type: "object"` with optional `properties` and `required`. | The model is served the family's tool. |
| How is something withheld? | `defer_loading: true` leaves the tool out of the initial system prompt. | Members disabled through `configs` are removed from the schema. |

The two ways of withholding work differently. A deferred custom tool is loaded only when tool search returns it in a `tool_reference` block, which identifies it by a `tool_name` of 1 to 256 characters. A disabled toolset member is absent from the schema that the model receives.

A computer toolset entry has just three fields: `type`, `configs` and `cache_control`. All of its members start enabled, including zoom. The single-tool options `display_number` and `enable_zoom` do not belong on a toolset entry, and zoom is governed by `configs.zoom.enabled` instead. On a custom tool, `type` is optional and can be `"custom"` or null.